The two money columns are blank in the tracking table for a Claude-powered chess-opening coach. The developer's laptop has only the lightweight report script, and he assumes that cost figures are unavailable without the bigger one.

They are still obtainable. In an eval hill-climb, where a Claude app is changed and rescored against a fixed eval round by round, the status table's `$/run` and `spend` columns both come from one value, `cost_usd`. Who produces it depends on the tooling:

- When the full report viewer is on disk, it derives `cost_usd`.
- When it is not, whoever runs the loop computes `cost_usd` from each result row's `model` × `usage`.

On his laptop the second case applies. He goes through each round's `vN/results.jsonl`, computes the cost of every row from its `model` and `usage`, and fills both columns from the resulting `cost_usd` values.